**Will a transcript show Claude's reasoning?**

*I'm reviewing how a Claude Code session went off track and hoped the Compliance API would include the thinking.*

It won't. Thinking blocks are absent from every Compliance API session transcript, whether local (run on a user's machine) or remote (run in the cloud). Both kinds contain the user prompts, returned as `text` blocks, the assistant responses as text output only, and the tool calls with their results. You can trace the session through those prompts, calls, and outputs. Read a local transcript with one limit in mind: it captures what Claude was asked to do and what Claude returned, which is different from a record of what occurred on the device.